# Worked Example: Planning a Chat Embed with the Zoom Plugin

A developer has the partner-built Zoom plugin from Anthropic's knowledge-work-plugins repository installed as a local Claude plugin. She wants Zoom Virtual Agent chat on her website and writes: "Should I use a campaign embed or an entry id? Low friction for visitors matters most."

**Matching the request to a skill.** Her message contains "campaign embed" and "entry id". Both appear in the trigger list of the plugin's `virtual-agent/web` skill, which covers the Zoom Virtual Agent SDK for web embeds. The remaining five triggers are "virtual agent web", "zoomCampaignSdk", "zcc-sdk", "waitForReady" and "engagement_started". The skill's metadata marks it `user-invocable: false`.

**Choosing the launch method.** She has named low friction as her main goal, and that is the condition in one of the skill's hard guardrails. When minimizing user friction is a priority, the skill prefers a campaign embed to an entry ID, so the campaign embed is the answer for her case.

**Handling a later failure.** Suppose the chat does not appear after she deploys, and she suspects her own application code. The skill sets a different starting point. Her Content Security Policy (CSP) and script host policy should be validated first, and debugging of business logic comes after that validation.